The same identifier showed up twice in Anthropic's streamed web search example for the Claude Messages API on Claude Opus 5.6: `srvtoolu_014hJH82Qum7Td6UV8gDXThB`. It appeared first as the `id` of the block at index 1, which made the `web_search` call, and again as the `tool_use_id` of the block at index 2, which returned what the search found. A search therefore spans two consecutive content blocks joined by that value, typed `server_tool_use` for the call and `web_search_tool_result` for the results.